`sdk_host.success`, `sdk_host.duration_ms` and `sdk_host.error_type` report the outcome of a call on Claude Code's `claude_code.host.mobile_simulator.action` OpenTelemetry event, which covers Claude Desktop's iOS Simulator tools and requires v2.1.213 or later. `sdk_host.success` is `"true"` or `"false"`, taken from the tool call's final result. `sdk_host.duration_ms` gives the call's running time in milliseconds. `sdk_host.error_type` appears when success is `"false"` and contains a short category such as `"no_device"` or `"tool_error"`, or the error type's name, never the error's message.